Instructions in the Enterprise Frontier Safeguards (EFS) storage template that mention the Claude Console or say to contact Anthropic are read differently by some customers. If another company supplied your `OrganizationId`, turn to that company instead. Send it your AWS account ID, bucket name and region before deploying, then report back when the stack is in place. Registering the S3 bucket is that company's job, and it, rather than you, presses "Test setup".